**Where should I test tools that Claude calls inside my MCP App?**

*We're on a Team plan. Does any Claude conversation work for this?*

No. Test app tools, the tools registered in an MCP App view so that Claude can change what's on screen, in Claude on the web. The conversation needs the unified Claude experience, which combines chat and Cowork. If your message box offers a choice of **Chat** or **Cowork**, your account doesn't have it.

On Team and Enterprise plans, an Owner or Primary Owner controls the experience with the **Chat and Cowork unified** setting, found in **Organization settings > Capabilities**. If you don't hold one of those roles, ask someone who does. App tools also aren't available in every organization or conversation, so keep your app working without them.